## `maxSize` and `accept` in `x-mcp-file`

`maxSize` and `accept` are the members of `x-mcp-file` that state the size and type limits of an MCP tool's file argument, in Claude's support for the experimental `io.modelcontextprotocol/files` extension. Claude can refuse a file over `maxSize` before it calls the tool. `accept` is only a hint. Repeat the limits in `description`, and check the size and type in the server as well.

```json
"description": "A PDF of up to 50 MiB.",
"x-mcp-file": { "accept": ["application/pdf"], "maxSize": 52428800 }
```